**We keep Git on another drive and link to it with a junction under Program Files. Will Claude Desktop accept that path as its SSH client?**

Not with Claude Desktop 4.4212.0 or later. An OpenSSH client that isn't Microsoft's, named by absolute path in the `sshClientPath` setting on Windows, has to be an `.exe` file under Program Files or Program Files (x86). From 4.4212.0 on, the path must still resolve to one of those two folders once every link and junction is followed, so a junction leading elsewhere fails the condition.

The other accepted location is a per-user client under `AppData\Local`. That setup also needs 4.4212.0 or later, uses a path that starts with `%LOCALAPPDATA%\`, and has conditions of its own.